The global endpoint type, which routes dynamically across all available regions with no pricing premium, is supported in each of the 27 AWS regions where Claude in Amazon Bedrock serves the Messages API. In ten of those regions it is the sole endpoint type: `af-south-1`, `ap-northeast-2`, `ap-south-1`, `ap-south-2`, `ap-southeast-1`, `ap-southeast-3`, `ca-west-1`, `il-central-1`, `me-central-1`, and `sa-east-1`.